**Each of our linked organizations has its own Admin API key, so I assumed each one could poll the Compliance API Activity Feed at the full rate. Is that right?**

No. The Compliance API limit of 600 requests per minute is a single budget per parent organization. Compliance Access Keys and the Admin API keys of all linked organizations share it, across every `/v1/compliance/*` endpoint.

For scheduled Activity Feed polling, add up the request rate over all keys, linked organizations, and concurrent workers, and keep that total below the shared limit. Read the `anthropic-ratelimit-requests-remaining` response header, which gives the budget left in the current window, and slow down before it runs out. A standalone Claude Console organization has no parent, so the budget applies to that organization across its Admin API keys.